A replacement for a Model Context Protocol (MCP) feature can arrive in the very revision that deprecates the old feature. No earlier revision is needed to prove it, because the deprecation becomes effective only at that revision's release, and the twelve-month minimum window that follows serves as the replacement's proving period. The reasoning is laid out in SEP-2596, the Specification Feature Lifecycle and Deprecation Policy, which was created on 2026-04-17.